The `anthropic-beta` header affects enforcement data on Claude API user profiles. When it has `user-profiles-2026-09-04` or an earlier user profiles beta, responses leave out `enforcement_status` and `enforcement_actions`, the fields that describe restrictions and bans on a profile. In the same kind of request, the `enforcement_status[]` list filter returns a `400`. Taking that beta out of your requests gets you the fields.